**Q: Which HTTP library does the Anthropic Ruby SDK build on, and where would provider quirks like Bedrock's streaming format go?**

The gem ships its own Net::HTTP transport, along with its own multipart writer and SSE (server-sent events) decoder. This runtime tier, `lib/anthropic/internal/**`, stays provider-agnostic and dependency-free. The repository's CLAUDE.md gives the purpose: the SDK can stream in both directions without pinning an HTTP stack on the applications that use it. Decoding that only one provider needs stays out of that tier. Bedrock's binary event-stream decoding, for example, lives in `helpers/bedrock/` and is applied from the Bedrock client's `provider_middleware`.